A chess-coaching app has a Java helper class full of `if` statements that work out how each teammate signs in to Claude. One person exports an API key, another has an auth token in the shell, and a third logged in from the command line.

The Anthropic Java SDK already covers all three cases with `AnthropicOkHttpClient.fromEnv()`. That call resolves credentials from the environment, and it can take them from any of these places:

- the `ANTHROPIC_API_KEY` environment variable
- the `ANTHROPIC_AUTH_TOKEN` environment variable
- a profile created by running `ant auth login`

The helper class shrinks to one statement that works for every teammate:

```java
import com.anthropic.client.AnthropicClient;
import com.anthropic.client.okhttp.AnthropicOkHttpClient;

AnthropicClient client = AnthropicOkHttpClient.fromEnv();
```

This form is also the preferred one for local development, where a key should not be hardcoded.